# Self-test: what the Claude for Government Admin Console accepts

The Admin Console is where administrators of Claude for Government manage settings, seats, seat tiers, and connectors. Answer each question before reading on.

**1. An admin types `1e3` as a seat count. Is it accepted?**
No. Release 2026.11.10.1 made a breaking change so that settings, seats, and seat tiers accept only plain numbers. The admin must type `1000`.

**2. An error appears under a number that was saved weeks ago. Are members affected?**
They are not. The same release shows an error under any out-of-range number, even one saved earlier, and an error on a saved number changes nothing for members.

**3. Can a directory group be mapped to a seat tier with a $0 spend limit?**
Release 2026.11.03.1 (breaking) changed the Group mappings page to refuse it, along with any seat tier that allows no models, since the group's members could not have used Claude for Government. A mapping that already pointed at such a tier stayed.

**4. How large can an Admin Console request be?**
Release 2026.11.06.1 (breaking) limited requests other than plugin uploads to 1 MiB. That release also set limits on the gateway API, which answers `414` to a URL over 8 KiB or a query string with more than 256 parameters. A longer `actor_ids[]` list on the Compliance API must be split across requests.

**5. May a connector name contain capital letters?**
Yes, as of release 2026.11.06.1. Changing only a connector's capitals can reset members' tool choices for it and ask them to connect again. When the name has capitals, Compliance API connector events include the typed name in a `display_name` field.